`anthropic_external_key` is the Anthropic Terraform provider resource for an encryption key that you attach to a workspace. The attachment is permanent: after a key is attached to a workspace, you can't detach it or replace it. The resource is restricted too, because its `provider_config` can't be changed once any workspace uses it. Using a different key requires creating a new workspace with that key.